While evaluating Netomi's Agentic Digital Experience (ADX) product, which adapts a brand's website to each visitor, a procurement analyst wants to know which AI model does the heavy thinking about a brand before any customer shows up. Netomi Founder and CEO Puneet Mehta said that Claude Fable 5.2 is among the models the company uses for this step, so it is one of several and not the only one. Netomi calls the step primed reasoning: much of a brand's complexity is worked through in advance, because much of what a model needs to understand about a brand stays the same across customers. The conclusions that Claude Fable 5.2 and the other models reach are kept in Netomi's digital world model, a structured graph of the brand's products, content, policies, and actions and the relationships between them.